# Troubleshooting: a Claude Code Desktop scheduled task didn't run or seems to be missing

These entries apply to local scheduled tasks, which run on your machine while the Desktop app is open and the computer is awake.

## The expected run never happened

**Check:** In the **Code** tab, click **Scheduled** (or **Routines** under the earlier name), open the task, and read its history. Skipped runs are recorded there alongside all other past runs.

**Diagnose:** Hover over the skipped entry. Desktop shows the reason, which is one of these:

- The computer was asleep.
- The previous run was still in progress.
- Other scheduled tasks were already running.

**Fix:** If you need the result today, click **Run now**, which starts the task at once instead of at its next scheduled time. For skips caused by sleep, turn on **Keep computer awake** in **Settings > Desktop app** or **Settings > This computer > System**. A closed laptop lid still puts the machine to sleep.

## A run from weeks ago isn't in the history

Older entries load on request. Click **Show more** in the history to bring them in.

## A one-time task has vanished from the list

A local one-time task that has already run may not appear on the **Scheduled tasks** page. Click the sort icon above the list and select **Include completed** to display it.